Yuki is a web designer on a marketing site team. Pages built with Claude Code keep arriving in the wrong typeface and an off-brand blue, because each developer describes the company look from memory or not at all.

The fix is a project skill in Claude Code. Skills are folders of instructions, each with a `SKILL.md` file, that Claude applies when a task matches. Those kept in the `.claude/skills` directory at the root of a repository are where team standards belong, including a company's brand guidelines, preferred fonts, and colors for web design. Yuki writes those rules into a skill in that directory, and everyone who clones the repo has them. She does not use `~/.claude/skills`, because that folder is for personal skills that follow one person across projects.